Whether a piece of logic deserves its own helper in the Anthropic SDK for Python comes down to a count. With a single caller, the code belongs inline at the place that uses it. With the same logic showing up in two places, one shared helper is kept. The wording "Inline a helper that has one caller" appears among the naming and helper rules in the `CLAUDE.md` file of the anthropics/anthropic-sdk-python repository.